Mei Lin leads staff training at an engineering consultancy. Her director has asked two questions: how much the whole company used Claude last month, and how individual employees used it on the day after a workshop.

The Claude Platform Organization API answers these with two analytics endpoints that differ in scope and in time span. Get Activity Summaries returns organization-wide activity summaries for a date range, which suits the monthly question:

```
GET /v1/organizations/analytics/summaries
```

List User Activity returns per-user activity for a given day, which suits the workshop question:

```
GET /v1/organizations/analytics/users
```

The per-user endpoint uses cursor-based pagination, meaning that results arrive in pages that the caller steps through with a cursor. Mei Lin asks `summaries` for a range of dates and asks `users` about one day.